**From required approvals to enforced gates**

Some human approvals have to remain even when Claude does much of the work, with release authorization, change management sign-off and edits to protected paths as examples. Deciding which ones survive falls to engineering leadership together with change management and compliance. Turning each into a hook, a script evaluated before Claude acts, is the platform engineer's job. An engineer whose action gets stopped should learn why and how to obtain approval, so both details appear in Claude's output. This sequence opens the "Hooks as approval gates" play in Anthropic's "The AI-native SDLC playbook".